**IAM permissions for Safety Case readers and responders**

*Minimum AWS permissions for the Enterprise Frontier Safeguards Case bucket on S3? Read and write, please.*

In Enterprise Frontier Safeguards (beta), a person who reads a prefix of the Amazon S3 Case bucket needs three permissions:

- `s3:GetObject` on the prefix
- `s3:ListBucket` on the bucket
- `kms:Decrypt` on the bucket's key

A reviewer who writes responses to Safety Cases needs two more: `s3:PutObject` on `review-responses/*` and `kms:GenerateDataKey` on the key.

Scope `s3:ListBucket` to the prefix with an `s3:prefix` condition. This matters for Transcripts in particular. The ones tied to Safety Cases are in `transcripts/flagged/`, while the rest of `transcripts/` can contain requests that never lead to a Safety Case.